**Our org webhook endpoint went to `disabled` and nobody on the team touched it. What causes that?**

Anthropic can disable it automatically. For organization webhooks (beta, Claude API), there are three triggers:

- The endpoint answers with a redirect, meaning a `3xx` status.
- The URL resolves to an IP address that isn't public.
- Deliveries to it keep failing.

The endpoint's `disabled_reason` field says why Anthropic disabled it. While it is disabled, its events are skipped, and they are not sent later, even after you turn it back on. Fix the cause, re-enable the endpoint with `"state": "enabled"` in an update request, and then check your resources directly to cover the gap.